**Thinking and effort on Claude Models on Google Cloud (Anthropic managed)**

Thinking is supported on Claude Models on Google Cloud (Anthropic managed), the Anthropic-run Claude API accessed through a Google Cloud project. The supported forms are adaptive thinking, extended thinking, interleaved thinking and preserved thinking, and turning off thinking is supported too. Effort is also available. Four related features are in beta: thinking progress updates, thinking titles, per-message effort and task budgets. Each feature's page has an **Availability** section that names the models supporting it.